**Q: Claude apps gateway asks for `offline_access` by default, so Google Workspace should hand back refresh tokens automatically, right?**

No, because Google ignores the `offline_access` scope. The gateway does request it by default to obtain a refresh token, but Google needs different settings. Set `oidc.scopes` to `[openid, profile, email]` and pass two extra authorization parameters through `oidc.extra_auth_params`. In `gateway.yaml`:

```yaml
oidc:
  issuer: https://accounts.google.com
  scopes: [openid, profile, email]
  extra_auth_params: { access_type: offline, prompt: consent }
```

A refresh token lets the gateway renew a developer's session silently. Without one, developers go through the browser login again each time their session expires.